**My understanding is that a plugin skill's description should contain the actual words people would say when they want it. Have I got that right, and does it apply to agents too?**

You have it right for skills. The best practices in Anthropic's create-cowork-plugin skill (in the knowledge-work-plugins repository) call for clear trigger phrases, meaning that a skill's description should include specific phrases users would say. That skill's own description does this, listing requests such as "create a plugin", "build a plugin" and "scaffold a plugin".

For agents, the subagents that a plugin defines in `.md` files, the recommendation takes a different form: their descriptions should include `<example>` blocks, which show the conditions that trigger the agent.